A consultant named Piotr inherits a Claude Code project in which a rule meant for test files seems to apply everywhere, and the sandbox policy from IT appears to be ignored. He has been deleting files one by one to find the cause.

Running `/status` is quicker, because Claude Code 2.1.359 (January 5, 2027) added several warnings to it. One appears when CLAUDE.md, a rule, a skill or an agent is saved as UTF-16; for CLAUDE.md and rules it also shows at startup. Another names rule files that load for every file, or may not load, because their frontmatter has an unclosed quote or another broken line, or their `paths` have an unclosed bracket or brace. A third, in both `/status` and `claude doctor`, reports managed `sandbox` settings that don't count because another managed source comes first.